**`page` and `next_page` on List Telemetry Destinations**

`page` is the optional query parameter that selects a page of results from `GET /v1/organizations/telemetry_destinations`, the beta Claude API endpoint for listing telemetry destinations. Its value is an opaque cursor, a string that the caller copies from the `next_page` field of the previous response. The first request leaves `page` out. Each later request passes the latest `next_page` value as `page`, and `next_page` is null once the last page is reached.